**Quantitative success metrics for a model**

Quantitative success metrics put numbers on how well a model performs. The evaluation answers in the Claude Cookbook guide "Retrieval augmented generation" (July 2, 2024) list F1 score, accuracy, precision, recall and improvement over a baseline. Each metric needs a specific target, and those targets should be drawn from four places: industry benchmarks, prior experiments, AI research and expert knowledge.